**How often the multi-workspace notice appears**

Claude Tag posts its notice "This channel is open to more than one Slack workspace" about once a month in each channel shared across Slack workspaces of your Claude organization. It doesn't attach the notice to every reply. Replies between notices run under the same organization defaults, meaning the access and settings on the **Slack** page and not workspace- or channel-specific ones.